A furniture retailer's Go service writes long catalog sections with Claude on Claude Models on Google Cloud (Google managed). It caches the product data and continues paused responses. After a refactor, continuation calls began writing to the cache again. The refactor changed how request bodies are serialized and lowered the output cap on follow-up calls.

Either change could be responsible. With Resumable Messages, the beta feature that resumes a paused turn, this platform has a particular prompt caching behavior: the order of a request's JSON fields, or a change to `max_tokens`, can cause another cache write.

In Go the field is `MaxTokens`, as it is in C#. PHP calls it `maxTokens`, and Java uses `.maxTokens()`. To avoid these two triggers, keep `MaxTokens` and the JSON field order the same across the turn's requests.